spArxx.io, a blockchain timestamping connector in the Claude marketplace, describes itself as "a tool for human creators to register and protect what they brought into existence." In return for registering a work, the creator gets a timestamp. spArxx.io calls that timestamp the creator's independently verifiable record of having registered the work first.